A client that assumes a workflow run never has more than 1,000 threads can be wrong. In Claude Managed Agents (beta), 1,000 is the server-set limit on threads over the life of one dynamic workflow run (an agent-started job divided among many threads), yet the actual number might exceed it. The sign that a run went over the server's limit is how it ended: its `result.error.type` is `"thread_limit_error"`. Your code has no setting for this limit.